Lesson bookings at a driving school live in a desktop calendar, and a consultant is choosing how Claude Sonnet 5.5 should control it. Her old projects contain two dated tool definitions, and the school hasn't picked a cloud yet.

For the earlier computer use tools on Claude Sonnet 5.5, acceptance looks like this:

| Tool type | Claude API | Google Cloud | Amazon Bedrock |
|---|---|---|---|
| `computer_20251124` | 400 | 400 | accepted |
| `computer_20250124` | not accepted | not accepted | not accepted |

No platform accepts `computer_20250124` for this model, so that definition is out. The `computer_20251124` code, with its beta `computer-use-2025-11-24`, remains an option on Amazon Bedrock. On the Claude API and Google Cloud, Claude Sonnet 5.5 accepts only the computer toolset, which is GA and needs no beta header:

```json
"tools": [{"type": "computer_toolset_20260801"}]
```